**Worked example: a discount, a coupon, and a thinking block**

A shopper asks Claude Opus 5.6 (`claude-opus-5-6`) through the Messages API: a $120 jacket is 25% off, there is a $15 coupon, and sales tax is 8%. Which should the store apply first, and what is the total?

**Without room to think.** Claude writes one token at a time, a token being a word or part of one. With no thinking step, the first words it produces already belong to the answer. It would have no place to compare the two orders or catch a slip beforehand.

**With thinking.** Thinking lets Claude test approaches and check results before answering. Here it works out both orders:

- Discount first: $120 less 25% is $90, and the coupon brings it to $75.00.
- Coupon first: $120 less $15 is $105, and 25% off leaves $78.75.

The first order is cheaper, so Claude discards the second. In a separate block it gives the answer: apply the discount first, and pay $81.00 after 8% tax on $75.00.

**What thinking did not supply.** The price, the discount, the coupon, and the tax rate all came from the prompt. Thinking adds no facts, and Claude works only from the prompt, tool results, and its training. Had the shopper omitted the store's price, more reasoning would not have been a substitute for stating it.

**How the amount varies.** Under adaptive thinking, requested with `thinking: {"type": "adaptive"}`, the quantity of reasoning follows the request. This comparison had two paths to test. A one-fact question would get little thinking or none from Claude Opus 5.6, and a tricky bug would get thinking at length.